**`echo` to check a Claude Code environment variable**

The `echo` command confirms that a variable meant for Claude Code is set. The check is useful because a successful assignment line prints nothing. Run it in the same shell where you made the assignment, using that shell's syntax.

macOS, Linux, WSL:

```bash
echo $API_TIMEOUT_MS
```

Windows PowerShell:

```powershell
echo $env:API_TIMEOUT_MS
```

Windows CMD:

```batch
echo %API_TIMEOUT_MS%
```